`default` is one of three values (alongside `on` and `off`) for **Enable Remote Control for all sessions**, the `/config` option in Claude Code that governs auto-connecting interactive sessions to Remote Control. Selecting it clears whatever you chose before. Claude Code then follows your organization's admin default when one is set, and falls back to its own default when none is. If the default that ends up applying to you is on, auto-connect isn't enabled silently: Claude Code asks you first, in a terminal session. With only `DISABLE_TELEMETRY` or `DO_NOT_TRACK` set, these defaults don't auto-connect your sessions.